**Q: Does the cookbook's vulnerability detection agent do everything in one long conversation, from threat model to final report?**

It does not. The Vulnerability Detection Agent, recipe 06 of the Claude Agent SDK cookbook in anthropics/claude-cookbooks, splits the work up. Threat modeling happens in a bootstrap-then-interview session built on `ClaudeSDKClient`, the SDK's stateful client, and that session writes `THREAT_MODEL.md`. Finding, triage and reporting are chained stages, each a separate call to the stateless `query()` function, and these calls emit schema-conformant JSON. The target in the recipe is C code, and the bugs being hunted are memory-safety bugs.